Has the model already started answering by the time your security server sees the request? No. Anthropic asks first and holds on until the server replies or the verdict timeout runs out. The same ordering applies to tool calls, none of which has run yet, and to files, which are not yet stored. These three checkpoints are the prompt frame, the tool call frame (sent with **Validate tool calls** on), and the file frame (sent with **Check files** on) of Inference hooks, a Claude Enterprise-only feature.